**If it's murky whether someone is a contractor or an employee, Claude won't guess and will send me to my accountant, correct?**

Correct, that is what the instructions call for. When a new hire's classification is genuinely unclear, the hiring-screener skill in Anthropic's small-business plugin tells Claude to say so plainly and point the owner to their accountant rather than picking an answer itself. This covers two questions: employee versus contractor, and exempt versus non-exempt. The skill treats classification as a value with legal and tax consequences, and notes that a misclassification discovered six months later is expensive. The plugin's README also states that it does not provide financial, tax, legal, or HR advice.